**Q: Anthropic's examples for Claude web search were all workplace stuff, right? Nothing for regular consumers?**

Not quite. Three of the four examples in Anthropic's March 2025 web search announcement were professional (sales teams, financial analysts and researchers), but the fourth was shoppers. Anthropic said shoppers can use Claude with web search to compare product features, prices and reviews across multiple sources, so that they make more informed purchase decisions. At the March 20, 2025 launch, the feature was limited to paid US users on Claude 3.7 Sonnet; Anthropic's May 27, 2025 update made it available globally on all Claude plans.